The Internal use only terms, the Commercial Terms of Service, and the Service Specific Terms are examples of the agreements that a customer may have with Anthropic. That agreement is the basis on which Enterprise Frontier Safeguards, known as EFS, is made available. Anyone planning to use EFS features such as customer-owned storage should also know its release stage, which is beta.